**A short glossary of names for Claude Opus 5.6**

Four different strings can end up standing for Claude Opus 5.6 in a codebase. Each entry below says what the string is and what to check before relying on it.

**Fixed model ID.** On the Claude API, the identifier is `claude-opus-5-6`. No date is appended to it, and there is no second, alias-style name to choose between. This one value is what goes in the request.

**SDK constant.** An SDK can offer a named constant for a model so that code doesn't spell out the string. The constant for Claude Opus 5.6 arrives with the latest version of your SDK. When reaching that version means crossing into a new major version, the update brings a second task: migrating to API version `2026-10-21`.

**Geography prefix.** On Amazon Bedrock's `bedrock-runtime` endpoint, the ID begins with a prefix that governs routing. In `global.anthropic.claude-opus-5-6`, `global` permits AWS to route requests worldwide. Confining requests to one geography takes that geography's prefix instead. Claude Opus 5.6 might not accept the prefix you use today, so look up the ones it takes before switching.

**Deployment name.** On Microsoft Foundry, you create a Claude Opus 5.6 deployment and send its name wherever the model ID is expected. Foundry offers the model hosted only on Anthropic. For a team coming from Claude Opus 5.5, 5 or 4.8, or from Claude Sonnet 5, 5.5 or 5.6, on an Azure-hosted deployment, the move changes where prompts are processed.